For a small plant-care chat app built on `claude-sonnet-5-5`, the developer is writing a help page. Occasionally a raw Claude API error has reached a gardener's screen, saying "The block is bound to a different conversation" and suggesting a setting called `thinking.block_binding.prefix_mismatch_behavior`. What should the page tell people who can't touch the code?

Someone who hits this 400 error in an app that isn't theirs has two things to do: start a new conversation, and tell the app's maintainer. Trying the same request again won't help, because the old chat's history still contains whatever the app's code changed. The error means one of Claude's `thinking` blocks failed the preserved-thinking prefix check: content before it was altered, or a thinking block between others was left out or moved. The report matters because new conversations can get the error too until the maintainer stops making that change.